Per-message effort, set as `effort` inside a system message's `output_config`, is in beta on Claude Models on Google Cloud (Anthropic managed). The covered models, grouped by family, are:

- Opus: Claude Opus 5, Claude Opus 5.5, Claude Opus 5.6
- Sonnet: Claude Sonnet 5.5, Claude Sonnet 5.6
- Haiku: Claude Haiku 5.5
- Fable: Claude Fable 5.1, Claude Fable 5.2
- Mythos: Claude Mythos 5.1, Claude Mythos 5.2